**Q: I have an existing PDF and just want to tack on a page with a line of text, in JavaScript. What does that look like with pdf-lib?**

Read the file's bytes, load them, change the document, then save it back to bytes and write them out. Inside an async function, following Anthropic's PDF skill reference in anthropics/skills:

```javascript
import { PDFDocument } from 'pdf-lib';
import fs from 'fs';

async function manipulatePDF() {
    const existingPdfBytes = fs.readFileSync('input.pdf');
    const pdfDoc = await PDFDocument.load(existingPdfBytes);
    const pageCount = pdfDoc.getPageCount();

    const newPage = pdfDoc.addPage([600, 400]);
    newPage.drawText('Added by pdf-lib', { x: 100, y: 300, size: 16 });

    const pdfBytes = await pdfDoc.save();
    fs.writeFileSync('modified.pdf', pdfBytes);
}
```

`getPageCount()` returns the number of pages. `save()` returns the modified bytes, and `fs.writeFileSync` puts them on disk.